**Passing a version string or beta values when testing a destination**

A request that tests a telemetry destination in the Claude API may carry a version string such as `2026-10-21`, and it may carry an array of AnthropicBeta values. Neither is required. The string goes in the `anthropic-version` header and the array goes in the `anthropic-beta` header of the beta organization endpoint Test a Telemetry Destination.